# Briefing: The Dazzer Plugin for Claude

Dazzer appears in the Claude plugin marketplace as a shared memory for AI tools. A person and that person's team use AI tools that read from the memory and save to it. The plugin does two things. It connects the AI to Dazzer, where the user signs in with a Dazzer account, and it supplies Dazzer's rules for using the memory, packaged as skills.

**What it connects to.** The plugin carries a connection, itself named Dazzer, which points at `graph.dazzer.io`.

**What runs locally.** According to the marketplace listing, Dazzer runs no hooks or scripts on the user's computer.

**What rules it adds.** Seven skills come with the plugin:

1. `capturing-what-settles`
2. `checking-before-answering`
3. `handing-over-documents`
4. `keeping-your-place`
5. `saving-and-correcting`
6. `talking-with-the-person`
7. `using-dazzer`

**Where to begin.** Although it comes last alphabetically, `using-dazzer` is the skill that the listing calls the entrance to a Dazzer memory. It sets out the verbs for working with the memory, which read, save, correct, confirm, forget and track the work. It also takes up two habits that other skills address as well: checking before answering, and saving what settles with its source. The names `checking-before-answering` and `capturing-what-settles` echo those two habits directly.